**Q: What data does my tool have to return so the `build-mcp-app` picker widget shows a list, and what comes back when the user picks something?**

The picker is the single-select list template in the `build-mcp-app` skill of the `mcp-server-dev` plugin (anthropics/claude-plugins-official). Its tool returns a text content block holding a JSON string with an `items` array, where each item has an `id`, a `label` and an optional `sub`. The reference gives the shape as:

```
{ content: [{ type: "text", text: JSON.stringify({ items: [{ id, label, sub? }] }) }] }
```

Each item becomes a clickable list entry showing the label, with `sub` beneath it in smaller text. A click sends a user message containing the item's `id`:

```js
app.sendMessage({
  role: "user",
  content: [{ type: "text", text: `Selected: ${it.id}` }],
});
```